Plants that want Claude to help quote make-to-order jobs, write up nonconformances and 8Ds, diagnose breakdowns or report morning numbers can find skills for those jobs in one plugin in the anthropics/claude-plugins-official repository on GitHub. Anyone adopting it should note the README's warning that Anthropic offers it as a reference implementation only, AS IS and without warranty, with no active maintenance or monitoring and no contributions accepted. The plugin is named Claude for Manufacturing.